# Troubleshooting: `imap_uid` is missing or `NULL` in the email-agent demo

These entries apply to the email-agent demo in the anthropics/claude-agent-sdk-demos repository, whose emails live in the SQLite file `database/emails.db`. The `imap_uid` column holds the UID, or message identifier, that the IMAP mail server uses for an email.

## The `emails` table has no `imap_uid` column

That column came from the `add-imap-uid.sql` migration, dated 2025-10-28, which added it to the `emails` table to store IMAP server UIDs. If your database lacks the column, apply the migration. With the SQLite CLI, the manual route is one line:

```bash
sqlite3 database/emails.db < database/migrations/add-imap-uid.sql
```

Check both paths in the command. The first is the database being changed, and the second is the SQL file that is read into it.

## The column exists, but older emails show `NULL`

This is the expected result, not a failed migration. Emails that were in the table before the migration ran have `NULL` for `imap_uid`. New emails synced after the migration have their UIDs populated. A table that mixes `NULL` values on older rows with UIDs on newly synced rows is therefore in a normal state.

## Concern that the migration removed emails

The demo's migrations are additive and don't delete data. A `NULL` in `imap_uid` means that the row has no UID recorded. It doesn't mean that the email was lost.